**`headersHelperArgs` on versions that do not know it**

`headersHelperArgs` lists the arguments that Claude Desktop on 3P passes to the `headersHelper` script of a `managedMcpServers` entry, the script that prints the auth header. A version of the app that does not know this setting passes no arguments at all. For that reason, have the script fail when an argument it needs is missing.

```sh
if [ -z "$1" ]; then
  echo "missing argument" >&2
  exit 1
fi
```